**Choosing how firmly to direct Claude Code's actions**

A user who wants an action governed by configuration, with no decision left to the model, has two deterministic tools in Claude Code: a hook, or a setup in which certain skills can be started by the user alone. When guidance that Claude weighs for itself is enough, the choices are the prompt, a line in `CLAUDE.md`, or a skill that Claude picks up on its own, all of which are non-deterministic.